A customer whose request already names the goal is meant to get steps and products together in one turn. Uncertainty about a quantity, or about whether a step belongs at all, goes onto that step as a written assumption while the items still go out. The searches run, each day, person or slot gets a step with items, and the catalog's gaps and substitutions "do a question's work." Anthropic's anthropics/commerce-agents repository gives Claude this rule in the shopping agent skill `planning-goals`.